Many AWS accounts to enroll, a console that doesn't allow the request, or an admin who sits at a different browser: each of these points to the AWS CLI over the Amazon Bedrock console when you request access to zero data retention (ZDR) for your end customers. For the case of a separate admin, the CLI route yields a link you can send. Whichever tool you use, wait until the admin who can accept Anthropic's terms is ready, and make a single request per account regardless of how many regions you use.